A cloud administrator sets up a shared tools image for a team that uses Claude through Google's cloud. A teammate says that the installed command-line tool, last updated in mid-November 2026, lacks the project-level data options that others on the team have.

The image holds an old build of the Anthropic CLI (`ant`). Version 2.14.0, released 2026-11-24, added three API features:

- Google-managed data controls for Google Cloud projects
- Google-managed data controls for user profiles
- support for compliance review cases, notices and items

The first one is what the teammate is missing, so the administrator updates the image to 2.14.0 or later. Support for Claude Platform on Google Cloud itself was older, having arrived in CLI version 1.39.0 (2026-10-07).